# How to Handle a Pasted Memory Export in KoalaFix

KoalaFix is a shared memory for software teams, offered as a connector in the Claude marketplace. Claude, Claude Code and a team's other AI assistants all connect over MCP to the same hosted KoalaFix server, which is why a note saved in one assistant can be recalled in another. That sharing does not extend to fetching data from elsewhere: KoalaFix does not fetch memory exports from other services. You can paste one in yourself.

1. **Paste the export from the other assistant.** KoalaFix saves it as a private note.
2. **Know who can see it.** A private note, the kind that the `save` tool keeps, is visible only to you. A full export of your organisation includes it, however.
3. **Find it later.** Search your private memory.
4. **Share it if you choose.** The `share` tool copies one of your private notes to the team when you ask.
5. **Retire it to hide it.** Retiring takes the note out of view.
6. **Erase the original to delete it.** This removes the note and any team copies as well.

Steps 5 and 6 have different results, since retiring hides a note and erasing removes it for good. Both actions belong to the `settle` tool, which can also dismiss an item, undo, or resolve a disagreement.